**Q: Finance wants a single line per linked customer for last month. How do I shape the query, and will customers who did nothing show up as zeros?**

Call either the usage endpoint or the cost endpoint of the Usage and Cost Analytics API with an Admin API credential. Group by `user_profile_id` and nothing else, and omit `time_bucket_width`. The result has one row for each user profile, the record (`uprof_…`) that represents a customer in your organization.

Idle customers won't appear as zeros, because a profile gets a row only when it has usage in the time range. If finance wants every customer listed, start from the profile IDs that you stored when linking and fill in the ones without a row yourself. Linked billing is part of the Claude Platform OAuth beta.